Getting a response without thinking from Claude Opus 5 (`claude-opus-5`) or Claude Haiku 5.5 (`claude-haiku-5-5`) involves two conditions in the Messages API request: effort stays at `high` or lower, and the `thinking` type is `disabled`. For example:

```json
{
  "model": "claude-haiku-5-5",
  "thinking": {"type": "disabled"},
  "output_config": {"effort": "medium"}
}
```

Claude Sonnet 5 (`claude-sonnet-5`) stops thinking with the same `thinking: {"type": "disabled"}` value. All three models would otherwise use adaptive thinking if the parameter were left out.